**What should a pre-flight check verify before forcing the advisor?**

*I maintain a shared client wrapper and want to catch bad combinations before they reach the API.*

Forcing the beta advisor tool means setting `tool_choice` (`toolChoice` in Java and PHP, `ToolChoice` in C# and Go) to:

```json
{"type": "tool", "name": "advisor"}
```

Check two conditions. First, the executor, meaning the request's main model, must accept forced tool use, and some models reject it. Second, the request must not use manual extended thinking (`thinking: {type: "enabled"}`) in place of adaptive thinking. Failing either one returns `400 invalid_request_error`. When forcing is unavailable, your wrapper can fall back to prompting for a call, which doesn't guarantee that the executor makes one.